**Tracking whether people are learning to use AI well**

Adoption figures show that people use AI tools, but they say little about whether those people are getting better at using them. To start answering that second question, Anthropic counted how often 11 observable collaboration behaviors appeared in thousands of conversations on Claude.ai. The resulting numbers are meant as a starting point against which later measurements can be compared as models change. This work first appeared on February 23, 2026, as an Anthropic Education Report titled The AI Fluency Index.